Lena, an office administrator on Windows, keeps a backup of her old Claude Desktop sessions on the department's mapped network drive. She wants those sessions in Claude Desktop on third-party (3P), but the import won't take them from that location.

In step 2 (**Claude & Code**) of the **Import from Claude** wizard, a user can add any other folder that holds sessions, for example a backup or a folder copied from another machine. On Windows, that folder has to sit on a local disk. The wizard can't import from a network share or from a mapped network drive. Lena's fix is to copy the backup folder onto her computer first, then add the local copy in step 2 and continue to **Review**. Her backup stays intact, since the wizard copies sessions.